Members of a Claude Console organization can lose sign-in, pending Anthropic's approval, when their organization-only Sign in with Claude app (beta) is opened to outsiders. For an app that Anthropic hasn't approved, list as many as 10 members as **Test users** first, save with **Test users only** selected, and publish afterward. An approved app whose homepage is on a proven domain can go straight to **Any Claude user**. Whichever choice is available appears on the **Settings** tab under **Who can link**.